Binary or large files, a spreadsheet such as `"${path.module}/files/template.xlsx"` for example, can be uploaded from disk into a Claude skill with only their SHA-256 kept in Terraform state. In the Anthropic Terraform provider this is done by setting `source` in a `file` block of `anthropic_skill`. To read the hashes, look up a file's `path` in the resource's read-only map of lowercase-hex values, which covers every file uploaded this way and is named `source_sha256`.